**Installing Claude Code through a Linux package manager**

An administrator of a Fedora, RHEL, Debian or Alpine system may prefer a package manager over piping an install script to Bash. Claude Code allows for that on those four distributions: it can be installed with apt, dnf or apk. The native install command, `curl -fsSL https://claude.ai/install.sh | bash`, remains the recommended method, and the package managers are an additional option beside it.